**Session creation wants an environment ID. How do I get one in Rust?**

*First day with Managed Agents, using the `anthropic` crate.*

The ID comes back when you create an environment. Name it with `EnvironmentCreateParams::new`, give it a cloud configuration that includes networking, and read `.id` from the result of the beta `create` call. All three types below come from `anthropic::types::beta::environments`.

```rust
use anthropic::types::beta::environments::{
    BetaCloudConfigParams, BetaLimitedNetworkParams, EnvironmentCreateParams,
};

let network = BetaLimitedNetworkParams::new();
let params = EnvironmentCreateParams::new("my-dev-env")
    .config(BetaCloudConfigParams::new().networking(network));
let environment_id = client.beta().environments().create(params).await?.id;
```

This example uses limited networking; list any hosts the agent needs in `.allowed_hosts([...])`. Run the code during setup and store `environment_id`. The recommended alternative is a version-controlled environment file synced with `ant apply`.